**HTTP 403 for a newly added teammate**

At a small architecture practice, the office manager onboards a new hire, whose first message in Claude Desktop fails. **View details** on the error shows HTTP 403 from Google. The practice uses Claude Desktop on 3P with Claude Models on Google Cloud (Anthropic managed), in which Anthropic operates the Claude API and Google Cloud handles billing.

Three checks go with a 403:

- The Google Cloud project ID is right.
- `claude.googleapis.com` is enabled on that project.
- The account has the `roles/claude.user` role on that project.

Each person or service account that connects needs `roles/claude.user`, so the manager confirms that the new hire has it along with the other two items. The role applies to every workspace in the project.